I work in private investments and a colleague mentioned we can get at our Chronograph data from inside Claude. Is that actually a thing?

Yes. The Claude marketplace lists Chronograph as a connector, with the description "Interact with your Chronograph data directly in Claude." According to that listing, the connector is designed for private investment workflows, so it targets the kind of work you do. It provides programmatic access to portfolio analytics and reporting data. The connector takes the form of the Chronograph MCP server, which exposes a set of tools for working with that data, and the marketplace page has an "Add to Claude" link for it.